The Miller demo document, a reference file in the onboarding skill of Anthropic's Claude for Financial Advisors plugin, begins with a notice headed "Fictional sample client." The notice says: "Every name, figure, and date in this document is illustrative and drawn from no system." It adds a statement about connected tools, the third-party systems an advisor links to the plugin: "Nothing here was pulled from, or should ever be written to, any connected tool."